**Creating the tool runner in Go**

*Q: I've built a tool called `weatherTool` with `toolrunner.NewBetaToolFromJSONSchema`. Where do the model, the messages and the iteration cap go?*

In the Anthropic Go SDK, `client.Beta.Messages.NewToolRunner` creates the beta tool runner, which handles the tool use loop. It takes a slice of `anthropic.BetaTool` first and an `anthropic.BetaToolRunnerParams` second:

```go
runner := client.Beta.Messages.NewToolRunner(
    []anthropic.BetaTool{weatherTool},
    anthropic.BetaToolRunnerParams{
        BetaMessageNewParams: anthropic.BetaMessageNewParams{
            Model:     "claude-opus-5-6",
            MaxTokens: 16000,
            Messages: []anthropic.BetaMessageParam{
                anthropic.NewBetaUserMessage(anthropic.NewBetaTextBlock("What's the weather in Paris?")),
            },
        },
        MaxIterations: 5,
    },
)
```

`Model`, `MaxTokens` and `Messages` are nested inside `BetaMessageNewParams`. `MaxIterations` sits one level up, beside that field on the runner params. The value 5 is an example.